"Learn my writing style" is a button under Writing style in the Settings of Claude for Outlook, part of Claude for M365. It is present wherever the add-in has a per-user key with which to mark the style guide as one user's. The button first says what Claude will read, and the read of sent mail runs after the user confirms. Learning the style again takes the same button and the same confirmation. The add-in also asks during setup if Claude can already reach the mailbox.